**Can `chats_count` tell me whether the project filter skipped spawned sessions?**

*Sessions in our project sometimes start further sessions for a user. I planned to check the project's `chats_count` for them.*

That number won't reveal them. On the Compliance API remote session list (`GET /v1/compliance/apps/sessions/remote`, Claude Enterprise only), `project_ids[]` restricts results to projects in the new projects experience. It does not return sessions that one of the project's sessions starts for a user, with threads on a user's machine as the exception. The project's `chats_count` leaves those started sessions out as well, so neither the filtered list nor the count includes them.